**How `get_forecast` queries the NWS API**

`get_forecast`, a tool in the TypeScript Model Context Protocol (MCP) weather server example, makes two requests to the NWS API, an outside weather service. The first goes to the `points` path with both coordinates formatted by `toFixed(4)` and yields a forecast URL. The second fetches that URL. Only the next 5 forecast periods are returned. Here `NWS_API_BASE` is the API's base URL and `makeNWSRequest` is the server's request helper:

```typescript
const pointsUrl = `${NWS_API_BASE}/points/${latitude.toFixed(4)},${longitude.toFixed(4)}`;
const pointsData = await makeNWSRequest<PointsResponse>(pointsUrl);
const forecastUrl = pointsData?.properties?.forecast;
// ...
const forecastData = await makeNWSRequest<ForecastResponse>(forecastUrl);
```